**`reference_id` on Claude user profiles: does Anthropic assign it, and must it be unique? Also, whose `country`?**

You supply `reference_id`, not Anthropic. It sits in the `external_user_details` of a Claude Platform user profile, the record for one end customer, and takes your own stable identifier for that customer. It doesn't have to be unique.

`country`, in the same object, is the end customer's country and not yours. In this Python SDK call, `cust-8f2a1c` is your ID for the customer, and `US` is that customer's country wherever your own business is located:

```python
client = anthropic.Anthropic()

profile = client.user_profiles.create(
    external_user_details={"reference_id": "cust-8f2a1c", "country": "US"},
)
```